**Why is `active_seconds` so much smaller than `duration_seconds` in my Managed Agents session's `stats`?**

They measure different things. `stats.active_seconds` accumulates only time spent in `running` status and leaves out idle time, such as waiting for a user message or a tool confirmation. `stats.duration_seconds` is the elapsed time since the session was created, so waiting counts toward it. Once a session is terminated, `duration_seconds` is frozen at the final update.

Both are optional numbers, in seconds, on the session object of the beta Managed Agents API. Don't confuse the first with `usage.active_seconds`: `stats.active_seconds` sums each thread's own active time, whereas `usage.active_seconds` counts overlapping activity from concurrent threads once and is the duration that runtime cost is priced on.